Claude Ship, Anthropic's product for automating GitHub pull requests, has usage-based pricing. Admins can set spend limits for Code Review and PR Steward, and Anthropic suggests sizing the cost by piloting on a few repos with caps set first. Claude Approvals has no base charge. However, classifiers in an approval policy are billed on the tokens they use, and a policy that uses Claude's review triggers a billed Code Review, even in observe mode, where Claude Approvals posts its decision but approves nothing.